**Bedrock prefixes for Claude Fable 5.2, Opus 5 and related models**

Claude Fable 5.2 takes the `global`, `us` and `eu` inference profile prefixes on Amazon Bedrock, while Claude Opus 5 adds `au`. These prefixes precede the base ID and set where AWS routes requests. None of the models here takes `jp`.

| Claude model | Base Bedrock ID | `au` |
|---|---|---|
| Fable 5.2 | `anthropic.claude-fable-5-2` | No |
| Mythos 5.2 | `anthropic.claude-mythos-5-2` | No |
| Opus 4.5 (deprecated) | `anthropic.claude-opus-4-5-20251101-v1:0` | No |
| Opus 5 | `anthropic.claude-opus-5` | Yes |
| Opus 4.6 | `anthropic.claude-opus-4-6-v1` | Yes |
| Sonnet 5 | `anthropic.claude-sonnet-5` | Yes |

All six take `global`, `us` and `eu`.